**Matching a floor plan before anything is saved**

Before a plant's machines can be drawn on a schematic of the floor, a person has to confirm the mapping area by area. An attached floor plan triggers this, as does a floor view request with no layout on file. The count comes first, then every proposed match in both spellings, verbatim, then the leftovers from each side. Nothing is saved in the first turn, and the second saves only with a name or role the person typed. This is Step 9a of the `daily-production-report` skill in Claude for Manufacturing, a reference-implementation plugin in anthropics/claude-plugins-official, governed by `reference/floor-schematic.md`.